**If I flip on every Claude API cost optimization at once, I won't know which one actually moved the number. Has anyone isolated them on a real agent?**

Anthropic's cost optimization cookbook does that. It is a runnable notebook, titled "Cost optimization on the Claude API," at platform.claude.com/cookbook/cost-optimization-cost-optimization. The notebook starts from a working agent, applies the cost levers from Anthropic's guide "Optimizing for cost and intelligence" one at a time, and reports cost per task after each step. Because only one lever is added between readings, you can see how much each addition changes the agent's spend. A lever here means any control that shifts cost, whether it saves money at the same quality or trades intelligence for savings.